To fetch a single certificate registered on an MCP tunnel from the command line, an existing integration sends curl to `api.anthropic.com` with three headers: a version, the `mcp-tunnels-2026-05-19` beta value, and a bearer credential.

```bash
curl https://api.anthropic.com/v1/organizations/tunnels/$TUNNEL_ID/certificates/$CERTIFICATE_ID \
    -H 'anthropic-version: 2026-10-21' \
    -H 'anthropic-beta: mcp-tunnels-2026-05-19' \
    -H "Authorization: Bearer $ANTHROPIC_API_KEY"
```

The command reaches Get Tunnel Certificate in the Claude Admin API. Because that endpoint is deprecated, superseded by `/v1/tunnels` on the Claude API, the call keeps working only until removal after the migration window.